**Q: New here. If I want Claude's Chrome extension to put something on my Google Calendar, do I need to spell out every button it should click?**

A short request is enough on that site. Claude in Chrome comes with built-in knowledge of how to get around popular platforms, among them Slack, Google Calendar, Gmail, Google Docs, and GitHub.

Commands as simple as "schedule a meeting" or "update the doc" work there without detailed step-by-step instructions. Anthropic says it is continuously expanding these site-specific capabilities. The extension is offered on the paid plans: Pro, Max, Ultra, Team, and Enterprise.